**Q: A new agent proxy rule shows `action: "deny"` in the Compliance API, so I can treat those requests as blocked, can't I?**

Read `mode` as well before concluding that. The `ccr_agent_proxy_rule_created` activity in `GET /v1/compliance/activities` describes an agent proxy rule, which decides what happens to a session's matching outbound requests, with two separate fields.

`action` says what the rule does with a matching request. Its values are `"allow"`, `"deny"`, `"require_approval"` and `"unspecified"`.

`mode` says whether the rule is in effect. `"enforce"` means it is enforced, `"shadow"` means it is only observed, and `"disabled"` means it is switched off; `"unspecified"` is the fourth possible value.

A rule created with `action` `"deny"` and `mode` `"shadow"` is therefore only observed, not enforced.